`target` in an Anthropic federation rule names the service account that a SPIFFE workload maps to when it calls the Claude API. Neighboring fields identify the federation issuer and the workspace, and this excerpt sets the scope to `workspace:developer`:

```json
"issuer_id": "fdis_...",
"target": {
  "type": "service_account",
  "service_account_id": "svac_..."
},
"workspace_id": "wrkspc_...",
"oauth_scope": "workspace:developer"
```

The rule has an ID of its own, in the form `fdrl_...`. Put that ID in the workload's `ANTHROPIC_FEDERATION_RULE_ID` environment variable.